Live sessions of a pharmacy-stock ordering agent depend on notes produced by a reorganization three weeks ago. The developer would like that old job out of her listings but fears that filing it away will take the notes along.

It won't. The job is a dream, a research-preview feature of Claude Managed Agents that builds a new output memory store from an existing store and past sessions. Archiving a finished dream leaves its output store untouched; that store is managed separately, through the Memory Stores API. The archived dream drops out of default list responses, yet it can still be fetched by ID. In Python:

```python
client.beta.dreams.archive(dream.id)
archived = client.beta.dreams.retrieve(dream.id)
print(archived.status)
```

The reverse also matters: anyone archiving dreams in order to get rid of their output stores must delete or archive those stores separately.